**One afternoon of Claude Code, three records**

An engineer in a Claude Enterprise organization works in Claude Code on a laptop, clears the context halfway through, and later opens a fresh conversation. The Compliance API reports this as three local sessions, because each record maps to a single client session ID and both actions start a new one. Code that stores these records should not parse the identifier or validate its shape, because the format might change without notice. The identifier is the session's `id` field, an opaque string.